At a small investment firm, the head of technology has four requests on his desk: one team wants automated agents for finance tasks, another follows world economies, a third tracks splits and spinoffs, and a fourth researches individual stocks. He would rather set up one connection than four.

viaNexus, whose vAST listing appears in the Claude marketplace, addresses these four areas together. The company describes itself as the leading financial data marketplace and fintech infrastructure for AI workflows; that ranking is viaNexus's own claim. It says it offers a unified integration for agentic finance, global macro, corporate actions and equity research, which line up with the four teams' requests. The integration takes the form of an MCP (Model Context Protocol) server powered by vAST, short for viaNexus Agentic Service Technology, and a client connects to it once.